**How to plan another year on Claude Opus 5.5**

A team running a product on Claude Opus 5.5 needs three things for its plan: the right identifier, the cost, and the time remaining. Claude Platform has a page for each.

1. **Confirm the identifier.** Claude Opus 5.5 is `claude-opus-5-5` on the Claude API, `anthropic.claude-opus-5-5` on Amazon Bedrock, and `global.anthropic.claude-opus-5-5` on Amazon Bedrock (bedrock-runtime). To understand how Claude model IDs, aliases, and pinned snapshots work, read "Model IDs and versioning" at https://platform.claude.com/docs/en/about-claude/models/model-ids-and-versions.

2. **Estimate the cost.** The base price of Claude Opus 5.5 is $4 per million input tokens and $20 per million output tokens. A month with 10 million input tokens and 2 million output tokens costs $40 plus $40, or $80, at those rates. The Batch API discounts input and output by 50%, which would bring the same volume to $40. For the complete price list, with batch discounts and prompt caching rates included, use the Pricing page at https://platform.claude.com/docs/en/about-claude/pricing.

3. **Check the timeline.** Claude Opus 5.5 is listed as Active (legacy) and will retire no sooner than September 22, 2027. Retirement commitments and lifecycle status for all Claude models are collected on the "Model deprecations" page, https://platform.claude.com/docs/en/about-claude/model-deprecations, so the same page serves a team that also runs other Claude models.

4. **Weigh a migration.** Claude Opus 5.6 is the current Opus model and has the same $4 / $20 base price per million tokens. Anthropic recommends considering the move from Claude Opus 5.5.